**Distributing turn activity to live subscribers in the Chat SDK quickstart**

While the research analyst in `managed-agents/chat-sdk` (anthropics/claude-quickstarts) works on a reply through its Claude Managed Agents session, a live activity feed on the page displays its tool calls. The app passes a turn's activity out to its live subscribers, and it does so within the process itself. The module responsible for that in-process fan-out in the Chat SDK × Claude Managed Agents quickstart is `src/activity.ts`.